The Mintlify plugin supplies Claude with knowledge of the Mintlify documentation platform. According to its listing in the Claude plugin marketplace, the plugin carries reference material covering every Mintlify component, navigation pattern and configuration setting. Claude draws component syntax and configuration options from that material, which the listing calls "precise reference knowledge".